After a first pass at small variants, a translational researcher is asked by her PI for gains and losses of DNA segments, and for an explanation of what each variant might do.

The Bio-Research plugin's nf-core/sarek reference has tool groups for both requests. Under CNV (copy-number variation) callers it lists `ascat` for copy number, `controlfreec` for CNV detection and `tiddit` for SV (structural variant) calling. For annotation it lists two tools: `snpeff`, described as functional annotation, and `vep`, the Variant Effect Predictor.

All of these names go into the comma-separated `--tools` parameter. To request copy-number results and both annotators, she could write:

```bash
--tools ascat,controlfreec,snpeff,vep
```